Other KMS keys fall outside the KMS permissions of the roles that give Anthropic access to your customer-owned Amazon S3 bucket under Enterprise Frontier Safeguards (in beta): those permissions cover only the key that the setup file makes for that bucket. Even with that key, a role can't encrypt or decrypt through a direct AWS KMS call. It has to go through Amazon S3 in the bucket's region, as enforced on `kms:GenerateDataKey` and `kms:Decrypt` by the `kms:ViaService` condition.